Reviewing Claude's changes in a Cowork project is possible from the thread when the organization runs Claude Desktop with its own model provider and has the project coordinator on. For edits to the project's folders, enter this command in the thread:

```
/diff
```

For additions or changes to the index of the project's memory, watch for the thread to say **Updated project memory**, then select those words to see the change.